The dashboard for a library's catalog assistant shows one response time that looks fine, yet Nadia, who runs the service, keeps hearing from patrons who waited far longer. A single number is hiding the slow cases.

When the Claude Cookbook's latency optimization notebook measures an agent built on the Claude API, it tracks two percentiles of task time. The first is p50, the median: half of all tasks finish within that time. The second is p90: 90% of tasks finish within it. Together they describe both the typical user experience and the slow one.

Nadia can log the seconds each task takes, then report p50 and p90 side by side for every configuration she tries. That way she sees what an ordinary patron experiences as well as what the unlucky ones do.